An onboarding assistant on Claude Managed Agents is given a spreadsheet of training links. It opens the file with the `read` tool and sees the addresses, yet each attempt to load one fails with `url_not_in_prior_context`. Moving the links into the system prompt changes nothing.

That error result comes from the `web_fetch` tool, which since October 7, 2026 fetches only URLs that have already appeared in the session in a qualifying place. A URL does not count when it appears only in:

- Claude's own output
- the agent's system prompt
- an attached document
- the output of a tool such as `bash`, `read`, or an MCP tool

Both of the developer's attempts fall on that list. The application should extract the links itself and send them in the text of a `user.message` event, which lets the agent fetch them.